`sandbox.autoAllowBashIfSandboxed` matters in Claude Code auto mode when `permissions.blockReadsOutsideWorkingDirectories` (v2.1.257 or later) is on and you connect through a cloud provider, an LLM gateway or proxy, or the Claude apps gateway, or lack server-side review. There, Claude Code can still prompt for file-reading and untraceable commands. The classifier model can review a recognized file-reading command instead only if this setting is `true` in user settings, managed settings, or settings passed with `--settings`, and the command runs in a sandbox that enforces the read block.